**When a relayed user statement can count as consent in auto mode**

Claude Code's auto mode classifier may accept a user statement passed along by a hook as user intent when the embedding application registered the `PostToolUse` hook as an in-process TypeScript Agent SDK callback and returned the statement in `classifierContext` (v2.1.236 or later) during the live session. Its power is capped at that of a user's message: it can meet a consent requirement, yet can't remove a block the message couldn't remove. The note becomes unverified context once the session resumes, or when a hook from settings files, plugins, skills or agent frontmatter annotates the same call.